Seven tools are named, in this order, on one Claude marketplace plugin page: AQCat, AqpotencyPotency, AqpotencyScreen, AqpotencyScan, AqpotencySelectivity, Check Job Status and Check Job Results. Anyone who meets a tool name such as AqpotencySelectivity or AQCat in the marketplace can trace it to the SandboxAQ plugin, which gives access to SandboxAQ's Large Quantitative Models (LQMs) and is found at claude.com/marketplace/plugins/sandboxaq.